Quotes at a 3D printing shop depend on a script that Claude runs to estimate material use. To detect broken runs, the shop's code scans the output for the word "error". It recently rejected a good quote because the customer's part was called "error_light_housing".

The Claude API reports the outcome directly. When Claude runs shell commands through the code execution tool, a server-side sandbox on Anthropic's infrastructure, the response includes a `bash_code_execution_tool_result` block. That block carries the code execution output, and its `return_code` field indicates success or failure.

The shop's code should go through the response's interleaved blocks, pick out those of type `bash_code_execution_tool_result`, and check `return_code` on each. The word scan can then be removed.